A developer building a tabletop campaign assistant wants to try a Claude API capability that hasn't left beta. His code uses the ordinary `client.messages()` calls, and he can't see where the opt-in goes.

The Anthropic Rust SDK, itself in beta, has a dedicated route for beta API features, with three parts. Use the types in `anthropic::types::beta`, such as `BetaMessageParam`. Name the beta on the params builder with `add_beta()`. Send the request through `client.beta()`.

```rust
let question = BetaMessageParam::user("Hello, Claude");
let params = MessageCreateParams::builder()
    .model(Model::ClaudeOpus5_6)
    .max_tokens(1024)
    .messages([question])
    .add_beta(AnthropicBeta::ContextManagement2025_06_27)
    .build();
let message = client.beta().messages().create(params).await?;
```

In this request, `AnthropicBeta::ContextManagement2025_06_27` is the beta being named. Compared with his existing code, the message type, the added builder line and the `beta()` step in the call are the visible changes.